# The environment around the Claude for Outlook pane

Claude for Outlook appears as a pane inside Outlook. The pane depends on the network, on the engine that Outlook uses to show add-ins, and on any software that filters content. Several problems trace back to these layers.

The network is one of them. When the pane reports "Claude couldn't load Office's add-in library", the address `appsforoffice.microsoft.com` may be blocked. An IT administrator allows it, and the user reopens the pane.

The Outlook edition is another. Outlook 2016 and 2019 in perpetual or volume-licensed form are not supported. They can run add-ins in an older browser engine, where the Claude pane may stay blank. Moving to a current Microsoft 365 subscription version of Outlook, or to Outlook on the web, is the fix.

On Windows, Outlook displays add-ins in the Microsoft Edge WebView2 Runtime. With version 137 or earlier, Claude may be unable to search, read attachments, or change an open draft. The runtime keeps itself updated by default and does so separately from Outlook and Microsoft 365 updates. If it has fallen behind, the organization may be managing its updates, so the user asks the IT administrator to install the latest version and then restarts Outlook.

Content blockers are the last layer. Some of them, ad blockers for example, disable those same features even when the browser is current. The user switches the blocker off, reloads the page or restarts Outlook, and repeats the request.